Sana is restructuring how a cosmetics brand defines its product fields. She needs to add a new field, revise a few existing ones, and see how her attribute classes are set up, and she wants to know which tools Claude would have for that work.

The Merchkit plugin for Claude lists eight tools for attributes and schema. Four deal with attributes, the fields that describe products:

- create_attribute
- get_attribute
- list_attributes
- update_attribute

Four deal with attribute classes:

- create_attribute_class
- get_attribute_class
- list_attribute_classes
- update_attribute_class

The names follow the same create, get, list and update pattern for both kinds of object. Merchkit's listing says write tools preview the exact change and wait for confirmation, so Sana would see each create or update before it reaches her catalog.